An online seller of ceramic mugs sold 8% less over the past week than over the week before. She cannot tell whether a drop of that size deserves her attention today.

The business-pulse skill in Anthropic's Small Business plugin rates the 7-day sales trend, which compares the last 7 days with the prior 7 days. By default it is green at 0% or above, yellow from -10% to 0%, and red below -10%. Her 8% decline is yellow; a 12% decline would be red.

This weekly band is wider than the skill's monthly one, where the month-over-month revenue trend turns red below -5%. The 7-day cutoffs appear under Revenue & Sales in the skill's thresholds.md file, and like the rest they are small-business defaults she can edit to fit her actual targets.